**Claude usage growth at Syracuse University, October to April**

Syracuse University gave a Claude license to every student, faculty member and staff member in October 2025. Anthropic's case study on the rollout reports that every category of user grew steadily from October through April. Measured as peak daily active users, students rose 394%, staff rose 214% and faculty rose 146% over that period.